A product designer has built tools where sliders on the left change a preview on the right. Now she needs to show how a dozen ideas relate, and no slider expresses "this depends on that". The concept-map template in the playground skill (Playground plugin, Anthropic's repository anthropics/claude-plugins-official) addresses the mismatch. A playground is a self-contained HTML explorer, ordinarily with controls on one side and a live preview on the other. According to the template, canvas-based playgrounds differ from that two-panel split because the interactive visual is itself the control. Users drag nodes and draw connections on the canvas rather than adjusting sliders. The sidebar remains, but it only supplements the canvas with toggles and list controls. For her tool, the relationships get entered on the picture itself.